# Keeping large fetches under control in Claude's web fetch tool

Claude's web fetch tool retrieves full webpages and PDF documents, and a long page can fill much of a request's context. The `max_content_tokens` parameter caps how much fetched content is placed in context. When a page runs past the cap, the tool truncates it, which makes token usage easier to manage on large documents. Claude Managed Agents offers the same setting: the `web_fetch` entry of the agent toolset accepts `max_content_tokens`.

```json
{
  "type": "web_fetch_20250910",
  "name": "web_fetch",
  "max_content_tokens": 100000
}
```

Two qualifications matter. First, the cap is approximate, so the input tokens actually used can differ from it by a small amount. Second, it governs text content only. Binary content, PDFs included, is outside its reach.

PDFs are bounded another way. A request has PDF page and size limits, and when a fetched PDF would push the request past them, the `web_fetch_tool_result` block comes back as an error with the code `content_too_large`. Any PDFs and images already present in the conversation use up part of those limits. Taking them out can make room for the fetch to go through.

A third case covers content that is neither text, HTML nor PDF, with a ZIP file as the typical example. The API estimates whether such content fits in what remains of the context window, and if it won't, the result can also be `content_too_large`. Fetches made from dynamic filtering, where Claude writes and runs code to filter content before it reaches context, skip this particular check. Dynamic filtering needs `web_fetch_20260209` or later and is available with Claude 4.6 and later models and Claude Mythos Preview.